**Q: I'm new to Anthropic's commerce-agents repo. What is the telecom example, and what can a shopper do in it?**

A: The telecom example lives in `examples/telecom` of the GitHub repository anthropics/commerce-agents. It models a demo carrier called ACME Mobile, built on fixture data, and it runs both the shopping agent and the merchant agent over one carrier catalog. The shopper-facing side is the storefront, which does four things. It compares plans in a matrix. It answers upgrade questions from the signed-in account. It shows a plan's service facts before that plan goes in the cart. Finally, it stages checkout. The merchant agent works through a separate web app, the portal, over the same catalog.